**Q: My memory handler implements `str_replace` as a replace-all, like most string libraries do. Is that what Claude's memory tool expects?**

No. In the recommended behavior for the Claude API memory tool (`memory_20250818`), `str_replace` edits a file only when `old_str`, the text to be replaced, matches verbatim in exactly one place. With zero matches or several, leave the file untouched and explain why.

When nothing matches, return:

```text
No replacement was performed, old_str `{old_str}` did not appear verbatim in {path}.
```

When the text occurs more than once, list the lines where it was found:

```text
No replacement was performed. Multiple occurrences of old_str `{old_str}` in lines: {line_numbers}. Please ensure it is unique
```

Count the matches before writing anything. To flag either message as an error, set `is_error` to `true` on the `tool_result` block.